**Q: It's mid-month and I want to compare against last month. How does the report-builder skill in Anthropic's Small Business plugin keep that from looking like my sales fell off a cliff?**

A: It checks period boundaries before showing any results. The skill warns that a partial current month compared against a full prior month always looks like a collapse, since the current figure covers only part of a month.

It gives Claude two ways to handle this. One is to compare like-for-like, so both sides cover equivalent windows. The other is to label the partial period explicitly, so the reader knows the current number is incomplete. This is one of several sanity checks the skill runs after computing the metrics and before delivering the report.